Marcus runs a weekly board game night and wants to tell the regulars where to find the artifacts he shares from Claude. He is writing the group's newsletter and needs to know what the web address of his page will look like.

His page is a Claude profile, a place where a user with a unique @name shares their artifacts. It is reached at a link of this form:

```
claude.ai/u/your-username
```

The part after `/u/` is a placeholder for the username, so Marcus's own link ends with the name he picks when he sets up the profile. That address is what goes in the newsletter. Claude profiles and usernames are in beta on Max and Ultra plans, which means Marcus needs a Max or Ultra plan to have one.